**Keeping MCP tool approvals to one Code session**

An administrator who wants new MCP tool approvals in Claude Desktop on 3P Code sessions to end with the session sets `mcpPersistentAlwaysAllowEnabled` to `false`. Users then see **Allow for this session** rather than **Always allow**, and nothing new is saved in Claude Code's settings files. Earlier grants survive the change, because existing allow rules and hooks continue to permit a tool until they are removed. Only the write tools of the built-in Microsoft 365 connector differ: the app disregards rules that users saved for them, yet a hook remains able to permit them.